**List Agent Versions (Amazon Bedrock): a complete curl call**

List Agent Versions returns the versions of one Managed Agents (beta) agent through the Claude API on Amazon Bedrock. A full curl call combines the regional URL, the `anthropic-version` and `anthropic-beta` headers, and AWS SigV4 signing. It reads five shell variables: `AWS_REGION`, `AGENT_ID`, `AWS_ACCESS_KEY_ID`, `AWS_SECRET_ACCESS_KEY` and `AWS_SESSION_TOKEN`.

```bash
curl https://bedrock.$AWS_REGION.amazonaws.com/anthropic/v1/agents/$AGENT_ID/versions \
    -H 'anthropic-version: 2026-10-21' \
    -H 'anthropic-beta: managed-agents-2026-04-01' \
    --aws-sigv4 "aws:amz:$AWS_REGION:bedrock" \
    --user "$AWS_ACCESS_KEY_ID:$AWS_SECRET_ACCESS_KEY" \
    -H "x-amz-security-token: $AWS_SESSION_TOKEN"
```